**What's admin.claude.com for when it comes to API keys? A colleague said to create our next Admin API key there.**

Your colleague is pointing you at Centralized Management, which left beta on December 8, 2026. With it, admin.claude.com became the place to create an Admin API key that works across all the organizations of a parent organization.

Two conditions apply. The parent organization must be enrolled in Centralized Management, and it must include a Claude Enterprise organization. Once both are true, a key made at admin.claude.com covers every organization under that parent.

The place of creation matters, because the same release made new Admin API keys from claude.ai and the Claude Console cover just one organization. Keys that already existed kept their access.